Each month a small company's owner signs invoices from an agency and three freelance writers, and he wonders how far that bill could fall with AI tools. One reference point comes from Anthropic's case study on Copy.ai, a go-to-market AI platform with tools powered by Claude. Kyle Coleman, Chief Marketing Officer at Copy.ai, said: "Some of our customers have gone from spending $15,000 to $20,000 a month on content creation with writers, freelancers, and agencies to now spending less than 20% of that." The case study links this to marketing professionals completing routine content creation tasks much faster and at a fraction of the cost. The owner should note the scope of the claim: Coleman described some Copy.ai customers, not all of them.